`design_project_sharing_updated` (`DesignProjectSharingUpdated`) is the Claude Compliance API activity for changes to a Claude Design project's link-sharing settings, returned by `GET /v1/compliance/activities`. It covers who the project's link works for and what people who open the project through the link may do. The permission after the change is in `new_link_permission`: "view", "comment", or "edit". Access granted to individual members is not part of this activity and is reported in `design_project_member_added`.